Nonprofits using a grant-proposal writer get a "reviewer notes" tab. Behind it, the drafting model consults another model, and the app prints whatever that second model recommended. The team plans to move the drafting to Claude Fable 5.2 and wonders whether the tab survives.

This setup is the advisor tool, which is in beta. The drafting model is the executor, and the consulted model is the advisor. A Claude Opus 4.8 executor could pair with an advisor that answers in plaintext, such as Claude Opus 4.8, and the tab displayed that text.

A Claude Fable 5.2 executor accepts only two advisors, `claude-fable-5-2` and `claude-mythos-5-2`, and any other returns a 400 error. Both deliver their advice encrypted, in an `advisor_redacted_result` block whose text the client can't read. The app can keep the advisor, but the code that reads the advice, and the tab built on it, must go.